**Q: What are the "children" on a TRES transaction? I keep seeing them in tres-tx-story and guessed each one is a single token moving.**

That guess is correct. In the TRES Finance data read by `tres-tx-story`, a skill in the TRES Finance plugin for Claude Code, each entry in `children[]` is a sub-transaction representing an individual token movement. The skill reads `asset.assetClass.symbol` for the token symbol (ETH or USDC, for example), `amount` for the quantity moved and `fiatValue` for the USD equivalent. `belongsTo.name` tells which internal wallet the movement belongs to. The counterparties are in `sender.identifier` and `recipient.identifier`, and `type` holds values such as GAS or TOKEN_TRANSFER.